**Q: My `PreToolUse` hook defers certain tool calls. Once in a while a deferred call gets refused outright instead. What triggers that in the Claude Agent SDK for TypeScript?**

One documented trigger is a non-streamed response that holds several calls. Version 0.3.349 of the Claude Agent SDK for TypeScript changed how a tool call deferred by a `PreToolUse` hook is handled: it is refused if it arrives in a non-streamed response that holds other calls too. A non-streamed response can occur, for example, after a failed stream.

In that situation Claude is told to retry the call alone. Both conditions matter for the refusal: the response was not streamed, and the deferred call had other calls beside it.